A security consultant named Wren is preparing a checklist for a client whose product includes handwritten code, third-party libraries, cloud configuration files and container images. Wren wants to know how many of these layers a single Claude add-on could examine.

The Snyk Security plugin in the Claude marketplace lists five supported scanning types. SAST, or Static Application Security Testing, analyzes source code. SCA, or Software Composition Analysis, looks at open source dependencies. IaC, short for Infrastructure as Code, covers security misconfigurations in cloud infrastructure. Container Security scans container images. SBOM/AIBOM generates and tests Software and AI Bills of Materials.

Wren can match each item on the client's list to a scanning type: the handwritten code to SAST, the libraries to SCA, the cloud files to IaC and the images to Container Security. The fifth type, SBOM/AIBOM, covers bills of materials.